Legal workflows that go deeper and are more specialized than anything a horizontal AI tool can replicate are what GC AI builds out of improvements in Claude, according to the Claude customer case study about the company. The process is described as ongoing: Claude's capabilities continue to advance, and the company continues to turn those gains into its workflows. In-house lawyers use the GC AI platform to research legal questions, review contracts, draft documents and communicate legal guidance.